Two colleagues set up the same translation-service key for a museum's audio-guide agent on Claude Managed Agents. One filled in the Console form and the other ran a script against the API. Neither chose where the key should be inserted, yet only the scripted one works with an endpoint that expects the key in a JSON field.

The defaults differ. For an `environment_variable` vault credential, `injection_location` says whether the real secret replaces the placeholder in request headers, bodies or both. Created through the API with the field omitted entirely, the credential has both locations enabled. Created in the Console, it is header-only by default.

To make them match, state the choice. In an API create call, put this inside `auth`:

```json
{ "injection_location": { "header": true, "body": true } }
```

In the Console, tick body injection on the form.